**We push Claude Code's `availableModels` list two ways, from the admin console and through MDM. Does it matter which one I use for laptops and CI scripts?**

For those surfaces, either works. `availableModels` is the administrator's allowlist of models that Claude Code users may select, and it travels by one of two routes: server-managed settings from the admin console, or MDM and managed settings files. The CLI and IDE, local sessions in the Claude Desktop app, and Agent SDK or non-interactive runs enforce both. Any surface enforces whatever allowlist reaches it; the routes diverge only for web, mobile, and cloud sessions and for Cowork. Admin-console delivery does need an eligible organization login or an OAuth token issued for the organization, so CI jobs that authenticate with API keys should get the file.